**Q: What should I type to get Claude Cowork to review a firm's bills and prep me for the partner call?**

With a matter system connected (iManage or NetDocuments) and a working folder holding your billing guidelines and matter budget tracker, use this suggested prompt:

```
Pull the billing and matter data for this firm from the connected matter system. Flag entries that are off-pattern against our billing guidelines, list every matter drifting against its budget with the variance and driver, and draft the talking points for the relationship-partner conversation.
```

It asks Claude for four things in order: the firm's data, the flagged entries, the drifting matters with the amount and cause of each variance, and the talking points.